**Deleting an identity provider from a Claude parent organization**

Deleting an identity provider (an SSO application with its SCIM provisioning) removes its domain routing and group-to-role mappings and disconnects its directory of synced users and groups. Users who were members only through that directory are removed at the next sync of a remaining directory. A parent organization's only identity provider can't be deleted, though its SSO or directory sync can be turned off instead. These rules are part of multiple identity providers, in beta for parent organizations enrolled in centralized management on Enterprise plans and Claude Platform.